**Q: I built my eval set from typical tickets, and the cheaper Claude model looks great on them. Am I done?**

Not yet. Typical tasks tell you about the median, and the bill is decided elsewhere. Compare Claude models on the hardest tenth of your workload's tasks.

The tasks that the cheaper model fails are the ones that set your cost, since one failure can charge you three ways. You pay for the tokens of the failed attempt, then for the retry, then for whatever the failure costs downstream. An eval made only of ordinary tickets can miss those cases. Pull out your hardest tenth, run each candidate model on it, and compare cost per completed task there.